**Q: We've built some custom Claude Code behavior that three of our repos need. Can my Agent SDK app pull it in from code instead of us copying files around?**

Yes, package it as a plugin. A plugin is a bundle of custom functionality that extends Claude Code and is meant to be shared across projects. The Claude Agent SDK can load plugins programmatically from local directories, which adds their capabilities to the agent sessions your app starts. Keep the plugin in one directory on disk and have each app point its `plugins` option at it. In the TypeScript Agent SDK:

```typescript
import { query } from "@anthropic-ai/claude-agent-sdk";

for await (const message of query({
  prompt: "Hello",
  options: { plugins: [{ type: "local", path: "/home/user/plugins/my-plugin" }] }
})) {
  // The plugin's features are available in this session
}
```

The Python Agent SDK has the same option on `ClaudeAgentOptions`.